To see only the instructions that a Slack workspace contributes to Claude Tag, read that workspace's stored values; do the same on a channel for the channel's own text. The organization's Slack defaults are the exception, and their text is found in claude.ai. Splitting up the joined text by origin isn't supported by the response, which gives the order of contributors without boundaries. That order is all the Claude Tag API (beta, Claude Enterprise only) conveys in the `sources` list for `instructions`.